**Q: What are the rules for memory paths in the results of `anthropic_beta_bedrock_memories`? Does capitalization matter?**

Capitalization matters, because paths are case-sensitive. In this data source of the Anthropic Terraform provider, the read-only `path` field is the hierarchical path of the memory within its store, for example `/projects/foo/notes.md`. Three more rules apply. A path always starts with `/`. It is unique within a store, so two memories in the same store do not share one. Its maximum length is 1,024 bytes. Given the case rule, `/projects/foo/notes.md` and the same path written with a capital letter count as different paths.